Mei-Ling runs a dozen background sessions a day in Claude Code, and her agent view list is crowded with finished jobs. She wants to clear them, but one conversation worked through a tricky caching bug that she may need to reread later.

Agent view, the research-preview screen opened with `claude agents`, offers two ways to delete a background session. She can press `Ctrl+X` twice on the session's row, or run this from her shell:

```bash
claude rm <id>
```

The row then leaves the list, unless Claude Code refuses the deletion. The conversation itself isn't lost: its transcript remains on her machine, and `claude --resume` gives her access to it. Her code needs more care than her transcript, because deleting from agent view removes a worktree that Claude created for the session, uncommitted changes included.